# Worked example: a reply arrives while the summary is being written

A developer is designing a recipe app's data model with Claude Opus 5.6 and uses on-demand compaction, the Claude API beta (`compact-2026-09-04`) that condenses a conversation into a signed `compaction` block on request. The history has three messages: a question about entities, Claude's answer, and a request for Recipe field names.

The application sends those three messages with `"compaction": {"type": "summarize"}`. While the API is writing the summary, the reply about Recipe fields arrives. Because that reply came after the compaction request went out, the summary doesn't include it, and it must follow the block as is. The next request, sent with the beta header, is:

```json
{
  "model": "claude-opus-5-6",
  "max_tokens": 2048,
  "messages": [
    {
      "role": "assistant",
      "content": [
        {
          "type": "compaction",
          "content": "Summary of the conversation: ...",
          "signature": "EuYBCkQY..."
        }
      ]
    },
    { "role": "assistant", "content": "For Recipe, use title, description, servings, ..." },
    { "role": "user", "content": "Now do the same for Ingredient." }
  ]
}
```

The text is shortened here; a real request sends the block exactly as returned. Back-to-back `assistant` messages are acceptable, since the block leads. The block could instead be the first content block of the first message, under either role.

Three variations go wrong. Leaving the original three messages ahead of the block triggers a 400 error, `compaction_block_misplaced`. Leaving them behind the block can pass without an error, and the API sends them to Claude a second time. Dropping the block can also pass without an error, and Claude then receives no summary.

Many turns later the application sends `compaction` once more. The resulting block folds in the first summary and every message after it. The old block is discarded, and only the newest one goes out from that point.